The Claude for Legal Individual Contributor License Agreement v2.2 applies to Contributions "present and future" that a Contributor submits to Anthropic, PBC. It also places an obligation on Anthropic in return. Anthropic shall not use the Contributions in a way that is contrary to the public benefit, or in a way that is inconsistent with its bylaws in effect at the time of the Contribution.